Categorizing failures is the response to a stall in eval hill-climbing, the loop of changing a Claude-powered app and re-scoring it. One situation that counts as a stall is that no single failure behavior loses enough score to clear the noise floor, the eval's chance variation. Inflating the change is the wrong reaction. The loop categorizes the failures at that point, and the round's status message offers more reps (repeated runs of each case) or more cases, which is what lowers the floor.